Thinking has to go from any turns that are put back into a conversation after the Claude API compacts at a token threshold, a beta feature, on Claude models with preserved thinking. Removing it in application code before reinserting the turns is one option. A developer who prefers not to strip it can leave the removal to the API by using `prefix_mismatch_behavior: "drop_block"`.